**How the SDK finds a JWT that Kubernetes keeps replacing**

Kubernetes rewrites a projected service account token before its `expirationSeconds` elapses, so the JWT on the mount path changes over a pod's life. The Anthropic SDK goes to disk for the token on every Workload Identity Federation exchange, which means it picks up whatever JWT the file contains at that moment. To know which file to open, such as `/var/run/secrets/anthropic.com/token`, the SDK relies on one environment variable in the pod spec: `ANTHROPIC_IDENTITY_TOKEN_FILE`.